A training coordinator at a research institute needs to tell her scientists what a course covers before recommending it. For AI Fluency for Scientists (beta) on Claude Academy, she can describe six sections:

1. Lay the groundwork: plan how to collaborate with AI and set rules for which data to share.
2. Give AI the context and goals it needs, and make that context persist between sessions.
3. Build good habits for working with AI: seven habits that apply to any AI tool.
4. Learn to work agentically: hand over a whole workflow and judge whether to trust it.
5. Find the edge of Claude's evolving capabilities, keeping an experimental mindset.
6. Set benchmarks for the progress that matters to you, to measure new models against one's own tasks.